Dynamic workflows are programs, and their author is the agent itself. In Claude Managed Agents, a dynamic workflow runs many agents in the background and combines the results that they produce. The feature is one part of multiagent orchestration, which lets the agent of a session hand work to other agents, as subagents or in workflows, and consult an advisor model.